Anyone who wants to watch Anthropic's Code w/ Claude 2026 session on capabilities moving out of scaffolding and into the model can find a recording on claude.com. Code w/ Claude is the short form of Code with Claude, the name of the event. The session in question carries the title "The expanding toolkit".